Scheduled tasks that run in the cloud are treated as Cowork sessions in the cloud for search purposes on Claude Enterprise with a customer-managed encryption key (CMEK). Because those sessions aren't indexed, search can match a run's title and nothing inside it. Encryption is a separate matter: for scheduled tasks in the unified Claude experience, which brings chat and Cowork together, each task's name, instructions, and run content are encrypted with the organization's key.